An operations assistant at a motorbike parts shop has a mixed list for the week: correct a few product postings, bring the online range into line with the shop's catalogue, see how the ads performed, and check what similar parts are listed. The shop trades on eno.vn, a marketplace in Vietnam, and she wonders how much of the list one tool can handle.

The Eno.vn plugin for Claude Code lists capabilities that match each item. A user can find listings to buy or rent, post and edit listings, and sync a catalogue. For performance, the user can read views, leads and ad results. The plugin also manages webhooks, which are automatic notifications that a service sends to another system when an event occurs. All of this runs from Claude Code after she signs in with an eno.vn account.